**Q: I assumed my Helm release name would be prefixed onto everything, the way I'm used to. With cma-sandboxes the Deployment is just `cma-dispatcher`. Is that a bug?**

It is deliberate. The cma-sandboxes chart in anthropics/anthropic-cli uses fixed object names and does not prefix them with the release name. Whatever you call the release, you get `cma-dispatcher` for the dispatcher's Deployment, Service and RBAC, and `cma-sandbox` for the ServiceAccount, SandboxTemplate and SandboxWarmPool.

Three things assume those names: the dispatcher's defaults, the name on the certificate, and the URL that the fetch container uses. A release-name prefix would no longer match what they expect. Write your scripts and monitoring against the fixed names, and remember that one release covers one environment in one namespace.